Claude Opus 5.5, used in Claude Cowork, can read one photographed or scanned page closely enough to catch the small text, diagram labels and captions, and then produce a finished file for each audience that needs the material. The versions follow the description given in the prompt. Typical uses include a lesson written at three reading levels, a training document for different experience levels, onboarding guides for different roles, and customer documentation for different audiences.